Dynamic workflows in Claude Code are built for parallel, long-running work that can extend into hours and days. Progress is saved as the run goes, so an interrupted job picks up where it left off instead of starting over. Anthropic also states that, because the coordination happens outside the conversation, the plan stays on track no matter how big the task gets.